**Platform reference: what Windsor.ai for Paid Media does on each ad network**

Made by Windsor.ai and listed in the Claude marketplace, the Windsor.ai for Paid Media plugin creates, changes and reports on ad campaigns from Claude through Windsor.ai. The entries below give, for each covered platform, what the plugin's listing says it can create and which included skill analyzes and manages that platform's ads.

- **Google Ads.** The plugin can create Search, Display and Performance Max campaigns and can add negative keywords. The skill is `google-ads`.
- **Meta Ads (Facebook and Instagram).** Campaigns, ad sets, ads and lead forms can be created. The skill is named `facebook-ads`, and it covers both Facebook and Instagram placements.
- **TikTok Ads.** The plugin can create campaigns, ad groups and ads.
- **ChatGPT Ads (OpenAI Ads).** The creatable objects match TikTok's: campaigns, ad groups and ads. The skill is `chatgpt-ads`.
- **Microsoft Ads (Bing).** Ad groups, keywords and responsive search ads can be created. The skill `microsoft-ads` covers Microsoft Advertising, or Bing Ads.
- **Amazon Ads.** The `amazon-ads` skill analyzes and manages Sponsored Products, Sponsored Brands and Sponsored Display.
- **LinkedIn Ads.** Analysis and management go through the `linkedin-ads` skill.

Beyond creating these objects, the plugin can set budgets and bids, according to its listing. A request about Instagram placements therefore falls under `facebook-ads`, and a request about Bing falls under `microsoft-ads`.